A DevOps engineer at a travel booking company stores the intended Claude configuration for each Slack channel in a Git repository. She wants to compare the live channels with those files. She also noticed that one channel's instructions differ from last week and wants the name of whoever edited them.

An audit with the Claude Tag API (beta, Claude Enterprise organizations only) shows which settings apply in each channel and which level each value comes from. Her two goals have different routes.

For checking channels against configuration that she keeps, the fit is to sync settings from version control. For finding out who changed a Claude Tag setting, the fit is Claude Tag Activity Feed events. An audit remains the choice when she can't explain Claude's behavior in a channel, needs to locate attached access, or must report on every channel.